**Full-path matching on a Claude for M365 gateway**

Full-path matching is how an IT team restricts an LLM gateway to the endpoints that the Claude for M365 Office add-ins require. Each route matches an endpoint's entire path, including the part of `gateway_url` in front of it, such as `/bedrock`. Only the parts in braces vary:

```
POST /bedrock/model/{model-id}/invoke
```

A route that matches just the start of a path forwards everything beneath it too, so `/v1/messages` would also pass `/v1/messages/batches`. The gateway must keep answering the browser's `OPTIONS` preflight on each allowed path, and that request arrives without the token.